When code retrieves a spend limit increase request by ID from the Claude API, the data that comes back is a `BetaSpendLimitIncreaseRequest` object. Anyone searching the Claude API reference for this operation will find it under beta, in the organization group, with the title Get Spend Limit Increase Request. Its route is `GET /v1/organizations/spend_limit_increase_requests/{spend_limit_increase_request_id}`.